**After an SDK upgrade, tool loops start using message threads**

Upgrading to an Anthropic SDK release that has the message thread helper, for example Java 3.2.0 or Ruby 2.2.0, changes how tool loops talk to the Claude API. On platforms with thread support, turns are sent on a message thread (beta) with no opt-in, so later requests hold only new messages. If the API refuses with `thread_unsupported_request`, the loop carries on: the turn is re-sent unthreaded, as is everything after it. This is the beta tool runner's default, and its fallback setting is `continue_unthreaded`.